Midway through long sessions, a chemistry homework helper on Claude Opus 5.6 swaps its consulting model when the questions get harder. The request after the swap returns a 400.

The helper uses the Claude API advisor tool (beta `advisor-tool-2026-03-01`). Removing that tool, or changing its `model` or `caching`, is an edit to `tools`, and the edit invalidates the thinking blocks (the model's earlier reasoning) already in the history. Where the history-editing check is enforced, the request is rejected. On Claude Opus 5.6, Claude Sonnet 5.6, Claude Fable 5.2 and Claude Mythos 5.2, it is enforced for every account.

To allow the edit, add the beta `thinking-binding-controls-2026-08-01` and set `thinking.block_binding.prefix_mismatch_behavior` to `"drop_block"`. The setting is needed on the request that makes the edit and on every later request. The simpler route is to change the advisor only in new conversations.